**Q: Debit side of a payroll entry in the payroll-prep skill. What's on it?**

Two accounts, according to the Books Sync reference of the payroll-prep skill in Anthropic's small-business plugin:

| Account | Side | Source |
|---|---|---|
| Wages expense (or job cost) | Debit | Gross wages by person, allocated |
| Employer payroll tax expense | Debit | Employer share only |

The first line carries gross wages person by person, as allocated, and the account can be job cost in place of wages expense. The second covers only the employer's share of payroll taxes. Tax withheld from employees does not belong in that expense line; in the reference's standard entry, it appears on the credit side as a payroll liability.